**Surely `httpx.Timeout(120)` kills my request after two minutes? I use it to poll Claude Managed Agents events from Python.**

It doesn't. `httpx.Timeout(120)`, like `timeout=(5, 60)` in `requests`, is a per-chunk read timeout that resets each time a byte arrives. A trickling response can therefore block the call indefinitely, whether the cause is heartbeats, a wedged chunked-encoding body or a misbehaving proxy. Neither library has a total wall-clock timeout built in. For a hard deadline, track `time.monotonic()` at the loop level and break or cancel any single request that exceeds your time budget, using a watchdog thread or `asyncio.wait_for()` around async httpx. The preferred route is the SDK: `client.beta.sessions.events.list()` and `client.beta.sessions.events.stream()` handle timeout and retry sanely.